**If I put `host.name=build-7` in a server's managed settings for Claude Code, does only Desktop over SSH report it, or does the CLI too? And where does it show up?**

Both report it. Once `OTEL_RESOURCE_ATTRIBUTES` contains `host.name=build-7` in the remote machine's managed settings file, Claude Desktop SSH sessions send the name, and so does the Claude Code CLI on that machine.

The attribute arrives in the OTLP resource block. By default it is also attached to metric datapoints and events. If you'd rather keep it off datapoints, set `OTEL_METRICS_INCLUDE_RESOURCE_ATTRIBUTES=false`, which sends custom attributes in the resource block only.